**The `"experimental"` key in plugin manifests**

`"experimental"` is the key in a Claude Code plugin manifest under which `themes` and `monitors` should be declared. Claude Code 2.1.129 (May 6, 2026) made this change. Declarations at the top level of the manifest still worked in that release, but `claude plugin validate` warned about them.

```
"experimental": { ... }
```